A law librarian is asked by a patron for an AI tool to help research online rules for children. Before recommending anything, he wants to know where the answers come from. Does the tool draw on material that lawyers keep up, or only on what a language model happens to remember?

For neimo., k-ID's regulatory research assistant for children's digital safety, the Claude marketplace listing answers this directly. It says the plugin's answers are "grounded in a structured knowledge base maintained by k-ID's legal team rather than generated from model memory." Model memory here means what a language model retained from its training.

The librarian can therefore tell his patron two specific things, both as claims made in the listing. The answers rest on a structured knowledge base, and k-ID's legal team is the group that maintains it. The listing also says answers come with the law cited.